A yes and a no are both useful replies to an outreach email, and a small, specific request is what produces them. A vague request tends the other way and draws a vague non-response. From this reasoning comes a rule of one small ask per message, illustrated by the line "Worth a 10-minute call Thursday?" The rule belongs to the Slop Test, which Claude applies to drafts in the outreach-composer skill of Anthropic's small-business plugin.